**Q: New to this. If I add Helena by Enrich Labs to Claude, how does it know which brand it's marketing and which tools it can work with?**

It takes both from your Enrich Labs account. Helena by Enrich Labs is a Claude marketplace plugin that connects Claude to an autonomous AI marketing agent, and its listing states: "Helena works with the brand and integrations already connected to your Enrich Labs account." The listing also describes the agent as planning and executing growth marketing "across connected channels." The brand that Helena markets and the integrations that it uses are therefore the ones you have already connected in that account.